**`member_raised_count` and `member_lowered_count`**

`member_raised_count` and `member_lowered_count` are fields of the `claude_artifact_folder_moved` activity in the Claude Compliance API feed (`GET /v1/compliance/activities`). They count people with whom a folder containing the moved folder, directly or through other folders, was individually shared both before and after the move. `member_raised_count` covers those at a higher access level afterward, and `member_lowered_count` covers those at a lower one. A person's level is the highest that any of those containing folders gave them. The moved folder's own sharing is not compared, and each field is absent when it could not be determined.